`service_account_id` and `workspace_id` are the two arguments of the `anthropic_workspace_service_account` resource, in the Anthropic Terraform provider (public beta), that cannot be updated in place. Changing either one replaces the resource, which means Terraform destroys it and re-creates it. The first argument names the service account to add, and the second names the workspace.

```terraform
  workspace_id       = anthropic_workspace.example_workspace.id
  service_account_id = "svac_01SDCCSbTxrXDpWc1phhtcfK"
```